**At what point should a Windows Meeting SDK bot set up Zoom chat? At startup, or later?**

The complete integration example in the Zoom plugin (partner-built, in Anthropic's knowledge-work-plugins GitHub repository) waits until the app is in the meeting. Its meeting status callback, `onMeetingStatusChanged(MeetingStatus status, int iResult)`, checks for `MEETING_STATUS_INMEETING`. It then runs two of the example's own helpers: `initializeChat`, which gets the chat controller and registers the event listener, and `sendMessageToAll`, which posts a greeting to all participants.

```cpp
void onInMeeting(IMeetingService* meetingService) {
    initializeChat(meetingService);
    sendMessageToAll(L"Hello everyone! Bot has joined the meeting.");
}

void MeetingServiceEventListener::onMeetingStatusChanged(
    MeetingStatus status,
    int iResult
) {
    if (status == MEETING_STATUS_INMEETING) {
        onInMeeting(g_meetingService);
    }
}
```